A developer who sees scores climb on the transcripts studied between rounds has not yet measured a result worth reporting. In the `/claude-api hillclimb` loop for Claude apps, the step that reads transcripts and suggests edits is called the analyzer, and fixing exactly what it is shown is its job. Only cases kept away from it can give an honest number. Those unread cases are the held-out set, named *test* in the default train/test split, and the headline score comes from them.